One team's unusually busy month on Claude Enterprise can affect the whole organization, because the bill follows consumption and not just the number of members, and all consumption comes from a single shared pool. What limits how far that team can drain the pool is the set of spend caps an admin has configured. Setting them is optional at each of the three levels, and skipping a level leaves it with no limit at all.